**Two deployments, one question about release status**

A veterinary clinic software vendor has two engineering groups. One calls Claude directly, and the other works through AWS. Both want an appointment-summary agent whose commands run on the vendor's own servers, and the product lead asks whether both groups can build it and how mature the option is.

Self-hosted sandbox workers for Claude Managed Agents fit both groups. A worker is a process on your infrastructure that claims sessions from a queue so that their tool calls run there. The feature is offered on the Claude API and on Claude Platform on AWS, and its status is beta on each. Its beta header is `managed-agents-2026-04-01`. Supported models include `claude-opus-5-6`, `claude-sonnet-5-6` and `claude-haiku-5-5`. The lead should record the feature as beta in both groups' plans, since neither platform lists it as anything else.